**How several Claude Code instances work together as a team**

Coordinating multiple Claude Code instances takes one session that directs, others that carry out tasks, a record of the work, and a way to exchange messages. The directing role, spawning the others and coordinating them, falls to the main session, called the team lead. The separate instances doing assigned tasks are teammates. Work items sit in a shared task list, available to agents with the Task tools, and communication between agents runs through the mailbox. Together these parts make up an agent team, an experimental feature that is off until `CLAUDE_CODE_EXPERIMENTAL_AGENT_TEAMS=1` is set.